Can two separate claude.ai organizations share one tunnel to a private Model Context Protocol (MCP) server? No: service is limited to the organization that created it. Operators should avoid reading more into that limit than it gives, because callers are not authenticated along the way and each server should still require OAuth. Both properties, single-organization service and no caller authentication, describe the Claude Enterprise MCP tunnel.